**Q: We never edit history, but we load it from our ORM into dataclasses and re-serialize it for every Claude API call. Thinking blocks still get dropped. Why would that be?**

The round trip itself is a likely cause. On Claude models with preserved thinking, the API compares the conversation you send with the one that produced each thinking block, and it tolerates only a limited set of differences.

Rebuilding history from a domain model, whether ORM objects, dataclasses or a "normalize" pass, is where small drifts creep in. Interior whitespace changes, numbers get reformatted, keys are coerced, and content switches between string and block shapes. Such drift can fail the check even though nobody meant to edit anything. Store the `messages` array as sent and assistant content as received, then replay those bytes.